Course material for a yoga teacher training portal is already uploaded to Claude Platform: anatomy handouts as PDFs and sequencing notes as text files. The developer began writing two request builders, one per format, to get answers with supporting passages.

One builder is enough. With the Claude API's citations feature, a file stored through the Files API is referenced by a `source` of type `file`, and that shape is identical for plain text files and PDFs. The value of `file_id` is the `id` that the upload returned. In Python:

```python
def cited_document(file_id, title):
    return {
        "type": "document",
        "source": {"type": "file", "file_id": file_id},
        "title": title,
        "citations": {"enabled": True},
    }
```

The block goes in a user message's `content` list for a model such as `claude-opus-5-6`. The responses do differ: text files yield character indices, and PDFs with extractable text yield page numbers.